**Handling the verifier key set of the Access Transparency transparency log**

The verifier key set, returned by `GET /v1/compliance/transparency_log/keys` in the Compliance API's Access Transparency transparency log (beta), supplies the public keys for checking signed checkpoints. A verifier may fetch it on every run or hold it locally. One that holds it locally re-reads the endpoint when it meets a signature whose `key_hash` it does not hold. The `key_hash` is the 4-byte selector at the start of a signature line's decoded base64 value.